Two tests decide whether a vulnerability justifies shortening a Model Context Protocol (MCP) feature's deprecation window below twelve months. First, there must be a published security advisory or documented exploitation in the wild; either one is enough. Second, there must be no way to mitigate the problem in place. A vulnerability that passes both tests is what MCP's feature lifecycle policy calls an active security risk, the trigger for expedited removal of a specification feature.